**Q: What's supposed to change for the researchers themselves once Claude is doing quant work?**

Their time shifts toward judgment, according to Anthropic's guide "The AI Investment Firm". The outcome it states is that researchers spend more of their time judging which ideas deserve capital, because Claude handles more of the data exploration, feature engineering, and testing. The guide names a second part of the outcome that concerns how results are reported. Every trial is logged, so the reported statistics are adjusted for the number of tests run. This is Anthropic's stated outcome for using Claude in front-office quantitative research at investment firms.